# Worked example: a weekly deploy dashboard in Claude Code

Priya is an engineer in an organization on a Team plan. Every Monday she wants a dashboard of deploy failures, and she builds it as an artifact, an interactive page that Claude Code publishes to a private URL on claude.ai.

**Getting the data in.** The deploy records live outside her repository, so she connects an MCP server for that system to Claude Code. With the server connected, Claude can pull the records into the artifact while it builds the page. Her prompt:

```text
Build a dashboard artifact of last week's deploy failures by service and keep it updated as you investigate.
```

**Reusing the prompt.** By the third Monday she is pasting the same text each time. She turns the prompt into a skill, which lets her invoke it as a command in Claude Code.

**Making the page refresh itself.** Her teammates then ask for a status board that pulls fresh data through MCP connectors whenever someone opens it. That design depends on connector calls from the artifact. Priya assumes they are allowed because her organization's **Artifacts** toggle is on, but that toggle only turns artifacts on or off. Connector calls answer to a separate one, **Enable artifact connectors**, under **Organization settings > Capabilities** in claude.ai.

**What the Owner weighs.** She asks an Owner of the organization to review the setting. The Owner points out that it reaches beyond Claude Code: the same **Enable artifact connectors** toggle governs connector calls from artifacts that members create in claude.ai conversations. Changing it for Priya's status board changes it for those artifacts too.